**I'm new to the TRES plugin. When Claude makes a ledger link, will I have to tell it our company's subdomain each time?**

You shouldn't have to. The `tres-ledger-link` skill in the TRES Finance plugin for Claude Code tells Claude not to ask the user for the subdomain. Claude is to resolve it through the MCP `get_viewer` query and use the `orgName` value that comes back:

```graphql
query { viewer { orgName } }
```

That name fills the `<org-subdomain>` part of `https://<org-subdomain>.tres.finance/ledger`. The skill also directs Claude to state in its final message which subdomain it used, so if the value is wrong you can correct it in one shot.